A research software engineer in an astronomy lab has a working MCP tool, but it runs silently, and she would like it to log what it does, show progress and ask the user questions. According to Anthropic's mcp-builder Python guide in the anthropics/skills repository, FastMCP, the MCP Python SDK's high-level framework, can automatically inject a `Context` parameter into tools. It gives them logging, progress reporting, resource reading and user interaction. Two changes are needed. She imports `Context` alongside `FastMCP`, and she adds `ctx: Context` to the function signature:

```python
from mcp.server.fastmcp import FastMCP, Context

mcp = FastMCP("example_mcp")

@mcp.tool()
async def advanced_search(query: str, ctx: Context) -> str:
    await ctx.report_progress(0.25, "Starting search...")
    ...
```

FastMCP supplies `ctx`, and the tool body calls its methods, such as `ctx.report_progress` and `ctx.log_info`.